**My team writes class handlers as arrow-function fields. Can I do that for the tools in a Claude computer use driver in TypeScript?**

No. In the beta computer toolset of the Claude TypeScript SDK, tools on a `BetaAbstractComputerToolset20260801` subclass have to be methods, not arrow-function fields. Declare each as `protected override async`, with a `BetaToolsetCallContext` first and the tool's input second:

```typescript
protected override async screenshot(
  ctx: BetaToolsetCallContext,
  input: BetaComputerScreenshotInput
): Promise<BetaScreenshotResult> {
  return { data: await this.display.pngBase64(), mediaType: "image/png" };
}

protected override async cursor_position(
  ctx: BetaToolsetCallContext,
  input: BetaComputerCursorPositionInput
): Promise<BetaComputerCursorPositionResult> {
  const { x, y } = await this.display.cursor();
  return { x, y };
}
```

`screenshot` hands back base64 PNG data with its `mediaType`, and `cursor_position` hands back the `x` and `y` values. `this.display` is your own desktop wrapper.